**First time running `ant apply`, and it says `./claude-lock.json` does not exist. Did I skip a setup step?**

No, that message is expected. On a first run, `ant apply` (`ant` CLI 1.30.0 or later) announces that the lockfile will be created. The plan also names the credentials, host, organization and workspace that your Claude API resources will be created with:

```text
Resources will be created with
  credentials   API key (ANTHROPIC_API_KEY)
  host          api.anthropic.com
  organization  1b0c2a4d-6c1f-4f0e-9a57-2e8d1c3b4a5f
  workspace     wrkspc_01JwQvzr7rXLA5AGx3HKfFUJ
```

Check those lines, then answer `y` to approve. The command prints each file's status with the new resource's ID and writes the state to the lockfile:

```text
+ ./agents/summarizer.md  created    agent_011CYm1BLqPXpQRk5khsSXrs

Resources  + 1 created

State written to ./claude-lock.json
```

Commit that file together with your resource files.